**Java builder: how to choose the header for the key?**

*Proxy can't be changed, expects `X-Api-Key`. Anthropic Java SDK, OkHttp client. Shortest fix?*

Swap the `apiKey` call for `putHeader`. In the Anthropic Java SDK for Claude API version `2026-10-21`, `apiKey` on the `AnthropicOkHttpClient` builder produces `Authorization: Bearer <key>`, which your proxy won't read. Leave that method out and write the header directly:

```java
AnthropicClient client = AnthropicOkHttpClient.builder()
    .putHeader("X-Api-Key", apiKey)
    .build();
```

The Claude API takes a key in either header, so the proxy can forward `X-Api-Key` as it is. Should the proxy become editable later, switching it to read `Authorization` lets you return to `apiKey`.